The beta header value `managed-agents-2026-04-01` belongs to Claude Managed Agents. Developers can use the feature, in beta in every case, through Claude Models on Google Cloud (Anthropic managed), Claude Platform on AWS, Amazon Bedrock, or the Claude API. Anyone copying standard sample code for starting a session, meaning an agent instance in an environment, into an Amazon Bedrock project should expect to modify most of it. Some of the general session guidance is also inapplicable on Bedrock, so Claude Managed Agents for Amazon Bedrock is the guide to begin with.